**`inference_geo` is applied or cleared by a model override**

`inference_geo` can appear in the `model` object of a Claude Managed Agents agent (beta header `managed-agents-2026-04-01`), where it acts as a pin. A session created with `agent_with_overrides` can set it too: an `inference_geo` inside the session's `model` override takes effect. Leaving the key out of that override has a consequence of its own, since it clears the agent's pin for that session. The override below omits the key, so the session has no pin from the agent.

```json
"agent": {
  "type": "agent_with_overrides",
  "id": "agent_abc123",
  "model": { "id": "claude-opus-5-6" }
}
```